**Synthetic image detection is outside Claude vision**

Synthetic image detection is not something Claude vision offers. Claude vision, the image understanding capability on all Claude models including Claude Opus 5.6, cannot determine whether a picture was generated by AI. A prompt can still pose the question, but the reply might be incorrect. For that reason, developers should not rely on Claude to detect fake or synthetic images in applications built on the Claude API.